**Q: Java shop, one PHP app, and a teammate trying Rust. What do we each call to create, update and fetch a memory? Is there a shell option too?**

All four routes exist for Claude Managed Agents memory stores (beta), the stores that keep an agent's memories between sessions.

- **Java:** `client.beta().memoryStores().memories().create()`, with `.update()` or `.retrieve()` as the last call for the other operations.
- **PHP:** `$client->beta->memoryStores->memories->create()`, `->update()` and `->retrieve()`.
- **Rust:** `client.beta().memory_stores().memories().create()`, `.update()` and `.retrieve()`.
- **Shell:** the `ant` CLI has `ant beta:memory-stores:memories create`, `ant beta:memory-stores:memories update` and `ant beta:memory-stores:memories retrieve`.

Java and Rust both chain method calls, so watch the spelling: Java writes `memoryStores()` in camel case and Rust writes `memory_stores()` with an underscore. The CLI uses a hyphen, `memory-stores`.